A finding from risk detection, the agent review feature of self-hosted Claude Managed Agents, comes with the evidence and a recommended fix. To reach all three, open the **Risk detection** page in the console after a check has ended. Select one of the listed risks, and then select a session. This is the path for investigating a flagged agent.